**Catching implausible dates, gains and returns**

Suppose a private fund shows a gain of several multiples within months of being funded. That mark gets flagged as implausible for its asset type and holding time, and the advisor confirms it before use. A valuation dated before a position's first funding or contribution transaction is flagged too. So is a household or sleeve return that doesn't materially square with the sum of its parts, as when a single position carries the household while the rest is flat or negative, which is treated as a signal rather than a fact. These are the Magnitude, Temporal and Aggregation checks in the portfolio-rebalance-review skill of Claude for Financial Advisors.